**Connecting a CRM server on demand in an MCP host**

Suppose a model needs CRM capabilities and no such Model Context Protocol (MCP) server is connected yet. It asks the host what exists, and the host's registry lookup finds a Salesforce server. The model requests a connection, so the host learns the server's supported versions and capabilities through `server/discover` and fetches its tool definitions through `tools/list`. After the work is finished, the model has the server disconnected to free context. In MCP's 2026-07-28 example of dynamic server management, the model's three calls are:

```
search_available_servers("CRM")
enable_server("salesforce")
disable_server("salesforce")
```